**I'm a bit wary of AI answers on religious texts, because I never know where they come from. What does the Quran.ai plugin actually base its responses on?**

According to its listing in the Claude marketplace, the Quran.ai plugin grounds responses in verified Arabic Quran text, in translations, and in authentic tafsir, which is the term for commentary that explains the Quran. The listing also says where this material comes from: it is drawn directly from the canonical sources of quran.com and quran.org. The words "verified", "authentic" and "canonical" are the listing's own characterizations of those materials. The same listing describes quran.ai as the official quran.com AI study companion from Quran Foundation (quran.org).